An unfamiliar host in traffic from a self-hosted Claude Managed Agents server may still be legitimate. Beyond the inference provider and database, it could be a configured OpenTelemetry collector, single sign-on identity provider, secret manager or key management service, that service's credential issuer, an issuer of the model-call credential, a cloud provider's separate model-listing service, or another service you configured. A host matching none of those your deployment uses for the server's destinations is unexpected, and the place to find it is your egress proxy or firewall log.